**Checking an iOS app without leaving a Code session**

A developer who wanted Claude Code to compile an iOS app, run it and confirm that it worked, all inside one session, gained that ability on 2026-07-21. Claude Desktop v1.24012.0 delivered it as iOS Simulator support in Code. Getting back to the running app was also made quick: once the agent had launched an app in the simulator, the session titlebar showed a control that brought the pane back with a single click. That control was the iOS Simulator button.